**Pricing in the Claude Cookbooks Voyage AI embeddings guide**

The Claude Cookbooks guide `third_party/VoyageAI/how_to_create_embeddings.md` explains how to create text embeddings with Voyage AI, which it describes as Anthropic's preferred provider for text embeddings. It lists no prices for Voyage embeddings. Its pricing entry is a single sentence saying that the information is available on the Voyage website's pricing page, docs.voyageai.com/pricing, and should be checked there.